**A bedtime story that renders as a blank page**

A children's story app caps how far the Claude SDK may go in continuing a long tale by itself. Now and then the call returns without an error, yet the reader sees an empty screen.

This is how automatic resuming for Resumable Messages, a beta feature behind the `resumption-2026-10-08` header, hands back unfinished work. When a turn reaches the developer's limit, or when a response has no resumption token, the SDK returns the turn as it is. A block that Claude hadn't finished is placed in `incomplete_content`, and `content` can be empty.

Rendering code should not assume that a returned turn is a finished story. It needs to handle an empty `content` and check `incomplete_content` for the partial block before deciding what to show the reader.